A code-review tool escalates hard pull requests to Claude Opus 5.5 partway through a thread. Some threads start on Claude Sonnet 5.5 and others on Claude Fable 5.1, and only the second group reports dropped reasoning.

The difference comes from which `thinking` blocks (replayed reasoning) Claude Opus 5.5 can read. It reads those from Claude Opus 5, from earlier Opus, Sonnet and Haiku models, and from Claude Sonnet 5.5 and Claude Haiku 5.5. Blocks from Claude Fable or Claude Mythos models are unreadable to it. Model switches behave alike on every platform that offers both models.

Going from Claude Fable 5.1 to Claude Opus 5.5 thus counts as a downgrade. The request returns 200, and with the beta header on, each lost block is reported as `model_binding_mismatch`. To carry reasoning through the escalation, the tool should start threads on a model in the readable set.